**Asking Claude Tag what it can access**

This Slack message makes Claude Tag list its current reach in any channel:

```
@Claude what can you access from this channel?
```

Asking is the right method because access is set per channel rather than per person, so your own permissions are not a guide. If Claude cannot reach something, the channel was not granted that access. Another channel may have it, and an Owner or a Claude Tag admin of your Claude organization can add it.